A one-time code connects Claude Desktop to your Claude for Government web app account during an import, and it lasts only a few minutes. You type it into the tab that Claude Desktop opens in your default browser, approve the request there, and use your work account if a sign-in is requested. To get the code, click **Sign in to Claude for Government Web…** in the import dialog and then **Sign in**.